Some applications cannot afford slower responses, yet still see Claude Opus 4.8 reason too shallowly on complex problems. A targeted prompt instruction addresses this case:

```text
This task involves multistep reasoning. Think carefully through the problem before responding.
```

Such guidance is meant for situations where the effort parameter, which exchanges capability for speed and lower cost, has to remain at `low` for latency reasons and cannot be raised to `high` or `xhigh`.